The `cancel` method on `client.messages().batches()` in the Claude Java SDK cancels a Message Batch, which is a collection of Messages API requests that Claude processes asynchronously. Its argument is the batch ID, available from `batch.id()` on the object returned at creation. The call hands back a `MessageBatch`, the same class that `create` and `retrieve` return.

```java
import com.anthropic.models.messages.batches.MessageBatch;

MessageBatch canceled = client.messages().batches().cancel(batch.id());
```